A helper named `firstAnswer()` in a PHP escape-room hint system returns `$message->content[0]->text`. The owner now wants Claude to reason before giving hints, and the developer wonders whether the helper will survive the change.

It is unsafe. In Anthropic's PHP SDK, `$message->content` is an array of polymorphic blocks, meaning that its entries have different classes: `TextBlock`, `ToolUseBlock` or `ThinkingBlock`. Position zero is not reserved for text. With extended thinking enabled, a `ThinkingBlock` can come first, and on Claude Opus 5.6 thinking is always on. Accessing `->text` on `content[0]` throws whenever that block is not a `TextBlock`.

Checking the type first makes the helper independent of block order:

```php
foreach ($message->content as $block) {
    if ($block->type === 'text') {
        echo $block->text;
        break;
    }
}
```

This prints the first text block; removing `break;` prints all of them.